A startup-valuation side project has one sentence of instructions for its agent: build a discounted cash flow (DCF) workbook. The developer hopes that this sentence is enough for the agent to revise its work until it is good.

For an outcome in Claude Managed Agents (beta), a description alone will not do, because the rubric is required. An outcome is a target that the session iterates toward, and the rubric is a markdown document that lays out scoring criterion by criterion. Headings can group related criteria, with bullets under each:

```markdown
# DCF Model Rubric

## Revenue Projections
- Projects revenue for at least 5 years forward

## Discount Rate
- Beta, risk-free rate, and equity risk premium are sourced or justified

## Output Quality
- Key assumptions are on a separate "Assumptions" sheet
```

This text goes in the `rubric` field of the `user.define_outcome` event.